**A tea shop assistant that forgets its regulars**

Priya runs an online tea shop with a chat assistant. A regular told it on Monday that he avoids caffeine and spends about $30 a month. On Friday it offered him an expensive black tea, because most agents start every conversation from scratch.

Memory in Claude Managed Agents addresses this problem. It works like a shared notebook that the agent gets for each customer. The notebook is called a memory store. Claude writes relevant notes to the store during a session, and the notes are still there when the same customer returns.

Priya's developer creates a store for the customer and attaches it to each of his sessions, so his budget and the ingredients he avoids carry across visits without being repeated. Memory stores are part of the Claude Managed Agents public beta, and the API may change before general availability.